**One message that ends a wait and reports the outcome**

Claude is paused on a `wait` call, and the background job it was waiting for has just finished. A single `user` message to the Claude API settles both. One `tool_result` answers the wait call, and another points back to the original slow call by its `tool_use_id` and carries the output, with `status` omitted since the output is final.

```json
{"role": "user", "content": [
  {"type": "tool_result", "tool_use_id": "toolu_02", "content": "A result arrived."},
  {"type": "tool_result", "tool_use_id": "toolu_01", "content": "227 passed, 1 failed: test_login"}
]}
```

In async tools, the block for `toolu_01` is called a late result.